A `curl` command can sit in an Agent Skill's written instructions as well as in one of its scripts, so an enterprise reviewer searches both places. The other strings to search for are `fetch`, `urllib`, `requests.get` and `http`. If the Skill turns out to reference an external URL, the reviewer verifies that its domain is an expected one before deployment. The review checklist lists this work as the network call check and the step named "Confirm redirect destinations."